November 10, 2026 is the date on the Claude changelog entry in which Anthropic announced a shared brainstorming board for teams working alongside Claude. The release was a beta, and the entry placed it under the Claude product and the Artifacts feature. The board announced that day is called Claude Whiteboards, and at the beta launch it was offered on all paid plans.